An automation specialist maintains scripts that click through other companies' websites, and each redesign breaks one. Chase Adams, VP of AI Engineering at Rocket Money, described to Anthropic how his team treats the same problem under its "third way engineering" philosophy. A subscription cancellation should be codified into a procedure that a computer runs over and over until it breaks, usually because a website changed. At that point an agent steps in, figures out where it broke, self-heals the process, and turns it back into code so it can run on autopilot again. Adams said Agent Skills was where this clicked for the team, because with Skills "it isn't just markdown files anymore, you can put scripts in it." The team realized it was already working this way and turned the idea into a document the whole team follows.